**Scheduler specification for Security posture detection jobs**

*Scope.* This specification governs jobs that run Anthropic's sample Security posture rules in a security information and event management (SIEM) system, against activities pulled from the Compliance API Activity Feed.

**S1. Record a storage time.** Every stored activity needs the time at which the SIEM stored it. The sample rules call this `stored_at`. That name is a label used by the samples and does not come from the Activity Feed's field names. Any further name in a sample query, such as `allowed_user_ids`, stands for a list or alias of our own.

**S2. Add the run range.** The sample queries follow no particular query language and contain no time range. Each job supplies one: everything stored since that rule's last completed run, selected on `stored_at`. Selecting on `created_at` is not permitted, because an activity can arrive late. A rule departs from this only when its own description says so.

**S3. Exception for the burst rule.** The rule that looks for one person making many attestation changes in a short time counts across all stored activities, not just the new ones, and it windows them by `created_at` so that it measures the person's pace instead of our ingestion's. It alerts only when a group includes at least one activity stored since the rule's last run. A late activity can thus complete a burst whose other activities were stored earlier.

**S4. No alerts on silence.** A job fires on an activity that was stored and never on a missing one. An activity we lack may still be on its way, or the change may be one that the Activity Feed does not record. Comparing stored activities with current Security posture results is a separate check and does not belong in these jobs.